**Test, don't translate: moving a thinking budget to Claude Opus 5.6**

A team leaving Claude Opus 4.6, 4.5 or 4.1 may look for a level that matches its old `budget_tokens` value. The recommended path on Claude Opus 5.6 is measurement: run the team's real tasks at `medium` first, try other levels, and compare the results. In a Python `client.messages.create` call with `model="claude-opus-5-6"`, these two arguments stand where the budget was:

```python
thinking={"type": "adaptive"},
output_config={"effort": "medium"},  # or "max", "xhigh", "high", "low"
```

The first selects adaptive thinking, and the second sets the effort level.